A senior engineer has a bug report whose cause is buried somewhere in a long chain of function calls across several files. Following the path by hand would take most of his afternoon, and he prefers to work from the terminal.

Qodo Command is Qodo's CLI (command-line) agent, powered by Claude, and complex bugs like this are what it is used for. According to Anthropic's customer story on Qodo, it traces intricate code paths to identify fixes that would take engineers hours to find manually. Qodo Command reached a top 5 placement on the SWE Bench Verified benchmark. The story also names it, alongside the Qodo Gen IDE extension, as a tool for the planning and code generation stage of development.